# Three Questions Beyond the Basics of Claude Platform

Once a developer is comfortable with basic Claude API calls, three separate questions tend to get mixed together. Each has its own answer and its own overview page on Claude Platform.

## Which model answers the request?

A request names a model, as the Rust SDK does with `.model(Model::ClaudeOpus5_6)`. The choice matters because Claude models differ along two axes, capability and cost. The Models overview compares them on both, so a developer can weigh what a task demands against what the model costs.

## What can the application ask Claude to work with?

This question concerns features. Claude's capabilities on the platform include tools, context management and structured outputs, and the list continues past those three. The Features overview is the catalog for browsing all of them.

## How does the code prove who is calling?

Authentication is the third question. The Authentication page compares four methods:

- **CLI sign-in**, performed with `ant auth login`, is recommended for local development.
- **Workload Identity Federation** is the method to set up for code in CI or on a server with an identity provider.
- **App Attest** is a further method in the comparison.
- **API keys** are read automatically by the SDK and the `ant` CLI from `ANTHROPIC_API_KEY`.

Two of these interact: credentials from CLI sign-in are used automatically only when `ANTHROPIC_API_KEY` is not set.

## Sorting a request to the right page

"Compare our options by price" is a Models overview question. "See whether Claude supports structured outputs" belongs to the Features overview. "Move this job from a laptop into CI" is an Authentication question, and it points to Workload Identity Federation.